Deon sells handmade ceramics online. He asks whether a support chatbot can do more than talk. Shoppers want help with orders and refunds, and the occasional wholesale buyer asks for a quote that he doesn't want to lose in a chat window.

Chatbase's listing in the Claude marketplace says its AI agents also take ecommerce actions, and it gives Shopify orders and Stripe refunds as examples. The same listing says the agents handle lead generation and lead capture, with the leads sent to a CRM (the system where a business keeps its customer contacts) or to Zapier. For Deon, that covers both concerns on Chatbase's account: order and refund actions for shoppers, and a captured lead for the wholesale inquiry. With the official Chatbase MCP server connected, Claude can read the leads those agents collect.